A game studio is forming a new audio team, and its tools engineer, Mei, wants a fresh Claude Tag setup for them. She wonders whether the new setup will open up any access before she has configured it.

It will not. In Anthropic's beta organization API, she creates a Bundle, the object that carries instructions and grants such as repositories and credentials, with Create Bundle:

```
POST /v1/organizations/claude_tag/bundles
```

The new Bundle grants nothing and is not attached to anything. Mei adds Plugins, repositories, credentials and domains afterward through their own endpoints, and attaches the Bundle to a Slack channel or workspace in a separate request. There is also a ceiling on creation: the request returns 400 if the organization already has 400 or more Bundles.